**When did Opus 4.8 land in Claude Code, what effort level does it start at, and what did fast mode cost?**

Opus 4.8 arrived with Claude Code 2.1.154 on May 28, 2026. It defaulted to high effort in that release, and the recommended setting for your hardest tasks was the `xhigh` level, chosen with the `/effort` command:

```
/effort xhigh
```

The same release made fast mode on Opus 4.8 available at a fraction of its previous cost. The announced trade was 2x the standard rate in exchange for 2.5x the speed. Those two multipliers were stated for fast mode on Opus 4.8 as of that date.